**Q: I'm new to protocol writing. What other medicines can participants take during a trial, according to the clinical-trial-protocol skill that Anthropic published?**

Other medicines taken during a study are called concomitant therapy, and the skill in Anthropic's anthropics/healthcare repository handles them in protocol Section 6.6, Concomitant Therapy, with a target length of 50 lines. Its allowed medications are standard of care for the underlying disease, supportive care, medications for comorbidities (other conditions the participant has), and rescue therapies for breakthrough symptoms. Over-the-counter medications are generally permitted unless contraindicated. Vitamins and supplements are generally permitted too, but they must be documented. The skill produces preliminary protocols and states that professional consultation is required.